Newly appointed to look after a Model Context Protocol (MCP) extension, Ibrahim drafts a checklist of standing duties. He leaves it nearly empty, reasoning that an early prototype has no obligations yet.

SEP-3392 (Extension Lifecycle, created 2026-09-25) sets three rules that apply at every stage, Experimental included. First, the extension MUST stay associated with a Working Group or Interest Group, as SEP-2133 requires. Second, SEP-2133's licensing, contributor license grant, trademark and antitrust terms apply. Third, the extension MUST be listed on the extensions page of the MCP website with its current stage. A Beta extension's listing also shows its intended destination, which is either Stable (remaining an extension) or Core (promotion into the core specification). Ibrahim's checklist needs all three items now, plus a reminder to keep the website listing current when the stage changes.